**I want my Amazon Bedrock agent to use memory but never delete anything. Do I have to configure all the memory tools one by one?**

One override does it. In the `memory_toolset_20261030` entry of a Claude Managed Agents agent on Amazon Bedrock (beta), the optional `default_config` applies to every memory tool, and its defaults are `enabled` true and `permission_policy` `always_allow`. The optional `configs` array overrides `enabled` and `permission_policy` for individual tools:

```json
{
  "type": "memory_toolset_20261030",
  "configs": [{"name": "memory_delete", "enabled": false}]
}
```

Each `configs` entry identifies its tool through `name`, and a tool can have at most one entry. You may add a `type` field to an entry, but it must equal `name`.